After moving a documentation agent onto his company's own machines, an engineer notices that a shell command changed a style guide file he had marked as not editable. The guide is in a Claude Managed Agents memory store (public beta), a persistent set of text documents mounted at `/mnt/memory/<store-name>/` and attached with `access: "read_only"`.

How that setting is enforced depends on the sandbox. On cloud sandboxes, the mount is read-only at the filesystem level. On self-hosted sandboxes, the directory is a local copy downloaded by the SDK worker, and the restriction comes from the worker's `write` and `edit` tools and from the upload path. The filesystem does not block changes there, so `bash` can still alter the local copy. The engineer's edited file is consistent with this behavior.